A developer of a product-description generator runs Claude Opus 4.6 with a raised `temperature` to get livelier copy. The team would like the output to be marked as AI-generated and wonders whether that setting interferes.

It can. As announced on November 16, 2026, text generated by Claude Opus 4.6, Claude Opus 4.5, Claude Sonnet 4.5, and Claude Haiku 4.5 carries Anthropic's text watermark on supported platforms. The Claude Help Center article "How Claude marks AI-generated content" lists those platforms.

There is one condition on sampling settings. If a request to one of these four models sets `temperature`, `top_p`, or `top_k` to a non-default value, the text might not carry the watermark. To avoid that case, the developer leaves all three parameters at their defaults and checks that the platform in use is on the supported list.